The Zoom plugin's send-raw-data guide for the Zoom Meeting SDK on Windows lists "Wrong colors" among its common issues when custom video is sent into a meeting. It gives the cause as frames delivered in BGR rather than YUV, and the solution as converting them to YUV420. With OpenCV, the guide performs that conversion like this:

```cpp
cv::Mat yuv;
cv::cvtColor(bgrFrame, yuv, cv::COLOR_BGR2YUV_I420);
```